**"Strong versus anecdotal" in the debrief prompt**

The phrase "strong versus anecdotal" appears in the suggested Claude Cowork prompt for synthesizing interviewer scorecards, in the clause "which signals are strong versus anecdotal." Its job is to make the debrief brief weigh the evidence. With it, a pattern that shows up across four scorecards is weighted differently from an aside made by a single interviewer.